**How does Claude Code decide whether a plugin marketplace counts as "official"?**

By its name. A marketplace is a catalog listing plugins and where to fetch them, and its name puts it in one of three tiers:

* **Official**: it has one of Anthropic's official marketplace names, including `claude-plugins-official` and `claude-code-plugins`.
* **Community**: it has one of Anthropic's community names, such as `claude-community`.
* **Third-party**: any other marketplace.

Claude Code accepts the official and community names for marketplaces sourced from `github.com/anthropics/` repositories. The tier doesn't limit what a plugin can do: from any of the three, an installed plugin can run code with your user privileges.